**Starting from failing tests with Claude Code**

Defining requirements as tests, then confirming that those tests fail before any implementation exists, is how test-driven development begins. Anthropic's guide "Scaling agentic coding across your organization" shows this with an authentication system. Claude Code is first asked to "Create comprehensive tests for a user authentication system with registration, login, password reset, and JWT token management"; that is Step 1. Running the resulting tests and seeing them fail is Step 2.

```bash
pytest tests/test_auth_system.py -v
```